**Why the recipe assistant got slower**

After one report of outdated content, the developer of a cooking assistant forced every page retrieval to come fresh from the website. Now users wait noticeably longer, even for recipes that haven't been edited in years.

The slowdown comes from `"use_cache": false` on the Claude API's web fetch tool, a setting available in `web_fetch_20260309` and later. Skipping the cache adds latency, so it is meant for two cases: the user explicitly asks for fresh content, or the page being fetched changes rapidly.

An old recipe fits neither case. The fix is to go back to the default, `true`, for ordinary requests by leaving the parameter out. The app can then send `"use_cache": false` only on particular requests, such as when a user taps a "get the latest version" button or asks about a grocery deals page that changes constantly.